`session.ttl_hours` in the Claude apps gateway's `gateway.yaml` bounds how long a group change takes to affect policy matching. When a user's group changes in the identity provider, the gateway matches that user to a different `managed` policy at the next silent refresh, which falls within `session.ttl_hours`. A Claude Code session that is already running then needs one more step: it receives the new policy's permission rules at its next managed-settings poll, as much as an hour after the refresh.